The `cold-start-interview` skill of the `employment-legal` plugin (anthropics/claude-for-legal) sets a strict rule for probing integrations. Claude is to report ✓ only if an MCP tool call actually succeeded. Connectors that are configured but untested get ⚪, along with a one-line how-to for confirming them. Reporting ✓ from `.mcp.json` declarations alone is forbidden, because it misleads users into thinking something is wired up when it isn't.